**Where standing instructions belong in a bulk request**

Callum prepares listings for a real estate agency and has Claude draft hundreds of them in one bulk job. He glues the agency's tone rules onto the front of each property's details, so instructions and data sit in the same message.

Those rules fit a system prompt, and the Messages API takes one through the top-level `system` parameter. In the Message Batches API (beta endpoint `POST /v1/messages/batches`), each item in `requests` has a `params` object with the Messages API creation parameters for that individual request. Top-level therefore means inside that request's `params`, next to `model`, `max_tokens` and `messages`. Callum moves the tone rules into `system`, leaves the property details in a `user` message, and includes `system` in the `params` of every request that needs the rules.